To archive one thread of a Claude Managed Agents session on Amazon Bedrock, send `POST /anthropic/v1/sessions/{session_id}/threads/{thread_id}/archive`, the Archive Session Thread call. Fetching that single thread takes `GET /anthropic/v1/sessions/{session_id}/threads/{thread_id}`, known as Get Session Thread. For every thread in the session, drop the thread ID and use `GET /anthropic/v1/sessions/{session_id}/threads`, which is List Session Threads.